Marek's logistics company runs its dispatch agent on several servers. A conversation that begins on one machine cannot be continued when the next request lands on another, so he wrote a cron job that copies transcript files between hosts.

The TypeScript Agent SDK replaces that job with the `sessionStore` option. It takes a `SessionStore` and mirrors session transcripts to an external backend so that another host can resume them. It is undefined by default.

A companion option, `sessionStoreFlush`, sets the flush mode for the store. It accepts `'batched'`, which is the default, or `'eager'`. This option is alpha, and it is ignored when `sessionStore` is not set.

```typescript
query({
  prompt: "Plan tomorrow's routes",
  options: {
    sessionStore: myStore, // your SessionStore
    sessionStoreFlush: "eager",
  },
});
```